**Q: I'm new to the initiating-coverage skill and trying to budget a draft. Apart from the two big critical parts, how many words does each piece of the report get?**

Task 5 (Report Assembly) of the initiating-coverage skill, in the equity-research plugin of Anthropic's anthropics/financial-services repository, gives a minimum and a target word count for eight sections that are not marked critical:

| Section | Minimum | Target |
|---|---|---|
| Investment Summary (Page 1) | 500 | 700 |
| Investment Thesis | 800 | 1,200 |
| Risk Factors | 600 | 900 |
| Company Description | 800 | 1,200 |
| Management Bios | 1,000 | 1,400 |
| Products & Services | 700 | 1,000 |
| Financial Analysis | 1,200 | 1,800 |
| Valuation Methodology | 800 | 1,200 |

The two sections marked critical, Projection Assumptions and Scenario Analysis, have their own larger counts.